**The reviewer clicked "reject" on a custom tool call. Is that handled like a call that already arrives marked `Deny`? I'm using Claude Managed Agents from Rust.**

The tool stays unrun in both cases, but what you send differs. When an `AgentCustomToolUse` event in the Managed Agents beta has `evaluated_permission` of `Deny`, the server answers the call and your client sends nothing. When it has `Ask` and your reviewer refuses, send `user_tool_confirmation` with `Deny`, and keep the call out of your map of approved calls.

```rust
Some(Permission::Ask) => {
    let allowed = approve(&call.name, &call.input);
    confirm(&call.id, allowed).await?;
    if allowed {
        approved.insert(call.id.clone(), call);
    }
}
Some(Permission::Deny) => {} // the server answers it
```

`Permission` is `BetaManagedAgentsAgentEvaluatedPermission`. `approve` gets the reviewer's answer, and `confirm` sends the confirmation with `Allow` or `Deny`.